**I've written my first custom skill for Claude. In what order should I test it? I don't want to skip something important.**

Work through five stages. First, check the skill's files while they are still on your machine, before any upload. Second, if you have Claude Code, try the skill there from your terminal. Third, upload it to your account in claude.ai or the Claude desktop app. Fourth, confirm that Claude actually loads the skill when a matching request comes in. Last, measure whether having the skill makes Claude's output better. The final two are separate checks, because a skill loading on your prompts doesn't show that the answers improved.